**Q: How do I block a specific MCP server that a plugin brings into Claude Desktop?**

List it in `deniedPluginMcpServers`, the managed configuration key for blocked plugin MCP (Model Context Protocol) servers. Claude Desktop v2.16120.0 added it on 2026-09-29. Its type is an array of objects, and each object carries a `serverUrl` string.

The name differs by deployment method. `deniedPluginMcpServers` is the MDM key for plist or registry deployment, while the JSON for a local file or bootstrap remote configuration uses the shorter `deniedPluginServers` inside the `mcp` object:

```json
{
  "mcp": {
    "deniedPluginServers": [
      {
        "serverUrl": "<string>"
      }
    ]
  }
}
```

Replace the placeholder with the server's URL.